# Worked example: a new plugin build whose scan stalls

A team ships an organization-owned plugin in a `manual` marketplace through a release pipeline on the Claude Platform Plugins API. Setup is finished, so the plugin is pinned: it stays on its served version, the one members receive, until someone chooses another. The team's time limit for a content scan is 15 minutes.

**Run 1.** The pipeline uploads build A and keeps the version's ID. After 15 minutes, the version's `content_scan` is still `processing`. Members are unaffected, because the pin keeps them on the served version.

**Run 2.** The team does not upload the same files, since that is the wrong response to `processing`. The run skips the upload and starts at **Check the new version's scan** with the kept ID. Had the scan stayed `processing` through several time limits, the team would have contacted support.

**Run 3.** The scan now reads `errored` with `reason` `scan_did_not_finish`, meaning it did not finish or its result is no longer available. This reason calls for a new scan, so the team uploads the same files as the next build, B, which gets its own scan. With `scan_unavailable` (the scan could not run, or its result is unavailable at the moment), they would have checked the unavailable result before doing anything else.

**Run 4.** Build B also ends `errored` with `scan_did_not_finish`. The same files have now produced the same `reason` on a new scan, so the team stops uploading them and contacts support.

**Run 5.** A feature change produces build C with different files. Later builds can still be uploaded, so C goes in, reads `pass`, and is promoted. The team stops checking the earlier builds.